At an insurance software vendor, an architect named Farid coordinates several Claude Managed Agents with a shell script of his own. The script starts one agent after another, then pulls every thread and sifts through them locally to find those in a particular state. He would like built-in support for this coordination.

Version 1.40.0 of the Anthropic CLI (`ant`), released on 2026-10-09, added three things to Managed Agents: workflows, multiagent configuration and thread status filtering. Workflows and multiagent configuration are the features to weigh against his orchestration script, and thread status filtering lets him narrow threads by status instead of sifting them himself. Version 1.41.0, released on 2026-10-14, then added the `execution_identity` field on Managed Agents agents. Moving to 1.41.0 or later gives Farid all four additions.